Skills on the Claude API, in full Agent Skills, are organized folders of instructions, scripts and resources, and they serve two audiences. Organizations apply them to brand formatting for documents, to notes and reports structured around company templates, and to company-specific analytical procedures. Individuals apply them to custom document templates, specialized data pipelines, and conventions for code generation or deployment.